`vaults.create` and `vaults.delete` act on a vault itself and never on the credentials it stores. On Claude Models on Google Cloud (Anthropic managed), the first IAM permission authorizes only `POST /v1/vaults` and the second only `DELETE /v1/vaults/{vault_id}`. A third permission, `vaults.update`, handles creating, changing and deleting a credential through these routes:

```
POST   /v1/vaults/{vault_id}/credentials
POST   /v1/vaults/{vault_id}/credentials/{credential_id}
DELETE /v1/vaults/{vault_id}/credentials/{credential_id}
```